"unverified - from memory" is the label attached to a remembered Claude API rate in a cost estimate, and it is repeated in every place the number appears. It marks the last resort, for any Claude model. Three better options come first, in order: Anthropic's live Pricing page; realized rates derived from the Usage and Cost Analytics API reports by dividing cost by token counts; and current rates supplied by the account's owner. A remembered number is allowed only when none of these is available and the user still wants a figure.